Does a go-ahead survive being passed down the chain? A developer of a school timetabling tool assumed so: the coordinator agent wrote "the head teacher approved these room swaps" in its handoff to a helper, and the developer expected that line to serve as the customer's approval.

Under the `auto` tool permission in a Claude Managed Agents (beta) multiagent session, where the server decides on tool calls, it does not. A subagent works in its own thread, and nothing there counts as the client's intent. Your client posts no messages in that thread, and what the coordinator writes to the subagent is excluded. To state intent, send it on the primary thread as `user.message` text or as the description in a `user.define_outcome` event.

The handoff is not invisible, though: the server can read such text, and it can influence a decision, even toward allowing the call.